**A linked customer has access to a Claude model that we don't. Can we call it when they're paying?**

You can't, because model access comes from your organization. With Linked billing, the beta Claude Platform OAuth feature that sends the charge for a Claude API request to a customer's own organization, the request itself still runs in yours.

Four of your settings therefore govern every customer-billed request: your rate limits, your usage tier, your model access, and your service tier. Plan capacity with that in mind, since traffic that customers pay for is subject to the same rate limits of your organization as traffic you pay for yourself.